The sidebar of a workspace-specific page in the Claude Console holds the workspace picker, the control for switching from one Claude Platform workspace to another. To use it, first open a page that belongs to a workspace. Files, at `platform.claude.com/files`, is such a page. Then choose the workspace that you want from the picker in the sidebar.